Hannah runs simulations for a university physics group. Her routine is to bring up a machine, run a batch, shut it off overnight, restart it when it hangs, and throw it away when the project ends. Now and then she needs a different size of machine. She wants to know whether Claude could have tools for each of those steps.

The Google Compute Engine MCP server on the Claude marketplace lists tools named for that lifecycle of an instance, meaning a virtual machine:

```
create_instance
delete_instance
start_instance
stop_instance
reset_instance
set_instance_machine_type
```

The first five correspond by name to creating, deleting, starting, stopping and resetting an instance. The sixth, set_instance_machine_type, concerns the instance's machine type. An MCP server such as this one supplies named tools once it is added to Claude.